**I keep seeing demos of AI shopping assistants, but I'm skeptical. My guess is that none of the Claude-based ones are actually live with real businesses. Am I wrong?**

By Anthropic's account, they were live. In "A guide to the anatomy of effective commerce agents," dated September 2, 2026, Anthropic said it had worked over the previous year with retailers, marketplaces, and travel, entertainment and telecom providers to build commerce agents using Claude. The guide reported that these agents were in production and that enterprise customers had seen larger carts and more efficient seller operations when using them.

Anthropic also said the agents shared a simple architecture: Claude in an agent loop, equipped with a set of skills, tools, and a strong eval suite.